Waiting for a decision makes sense only if the application was actually sent. When a company submits its application for the beta Enterprise Frontier Safeguards program through a vendor's link and gets a message that its organization isn't eligible yet, nothing went out from the Verification Portal, so Anthropic will not issue a decision. The sign of a normal submission is the application's page displaying **In review**.